**Version tags as the trigger for MCP Registry publishing**

A version tag such as `v1.0.0` starts the GitHub Actions workflow that publishes an MCP (Model Context Protocol) server to the MCP Registry, which is currently in preview. The workflow file, `.github/workflows/publish-mcp.yml`, listens for pushed tags that match the pattern `v*`:

```yaml
on:
  push:
    tags: ["v*"] # Triggers on version tags like v1.0.0
```

A release takes two commands. The first creates the tag, and the second pushes it to the `origin` remote, which sets the workflow running:

```bash
git tag v1.0.0
git push origin v1.0.0
```